**Q: We keep debating which single development task to point AI agents at first. How much does picking the perfect one matter?**

Less than you might expect, according to Anthropic's 2026 State of AI Agents Report. Organizations reported time gains at near-even rates across activities, including 59% for code generation and 58% for planning and ideation. The report takes this to suggest that teams find value wherever they apply these tools, which makes success less about picking the "right" use case and more about systematic adoption. It also argues that integrating AI agents across the full development process can compound the gains, turning what might be a 10–15% improvement in coding speed into meaningful acceleration of entire project timelines.